Code that logs cache usage for Claude on Amazon Bedrock has to read the right field names, and its author needs to know what happens when caching fails. The token length that a prefix must reach before a given Claude model caches it holds wherever that model is available. Still, for Bedrock, Anthropic's docs name a second reference that covers usage-field names, failure behavior and per-model minimums: AWS's prompt caching documentation.